**If my claude.ai login runs out mid-work, Claude Code just stops, doesn't it? So nothing else could get billed?**

Not necessarily. If you have also signed in with `ant auth login`, Claude Code can continue on that sign-in after your claude.ai login ends, and usage is then billed to your Claude Console organization. Claude Code 2.1.319 added a warning for this handover so that you notice it.

That version also added a line at startup naming the Claude Console organization being billed, in a case where Claude Code uses the `ant auth login` sign-in. When that line appears, it tells you which organization is paying for the usage.